**Limiting memory history by date**

To skip the memory versions written after a certain moment, give the Claude API an upper time bound; to skip those written earlier, give it a lower one. A version stamped exactly on a bound is still returned, because both bounds are inclusive. This request lists a memory store's versions created up to and including 10:00 UTC on March 15, 2026:

```
GET /v1/memory_stores/{memory_store_id}/memory_versions?created_at[lte]=2026-03-15T10:00:00Z
```

On the beta List Memory Versions endpoint, the upper bound is the date-time parameter `created_at[lte]` and the lower bound is `created_at[gte]`.